A consultant is wiring Zoom's speech features into a client's app with Claude's help, and she wants one trustworthy list of every endpoint instead of guessing from scattered blog posts. The Zoom plugin, a partner-built Claude plugin in Anthropic's knowledge-work-plugins GitHub repository, carries such a list. It is the reference file titled "Zoom AI Services API", stored at `skills/rest-api/references/ai-services.md` inside `partner-built/zoom-plugin`.

The file describes itself as the "Authoritative endpoint inventory for AI Services / Scribe." It can serve that role because it mirrors the official Zoom API Hub OpenAPI document for this product area. OpenAPI is the machine-readable description of an API's paths and operations. She opens that file, reads the table of methods, paths, summaries and operation IDs, and works from those entries.